Which leads are new, and which sources did they come from? How does the pipeline break down by stage, and which deals were won or lost? Questions like these, along with questions about leads that have had no follow-up, recent appointments and duplicate contacts, can be asked of Claude about a CRM (customer relationship management system). The Claude marketplace plugin whose listing offers these topics is Windsor.ai for CRM.